So that a teacher sees the shape of the class period before any detail, a science lesson plan opens with a single line naming the phases and their minutes. Beside that arc sit the standard's exact wording in a `special` callout, the anchoring phenomenon (by title or brief description, or flagged [suggested]) and a list of materials in which every item has a plain name. Anthropic's `k12-lesson-plan-creation` skill gathers these under the heading "At a glance" for all grade bands.